An events coordinator attached the wrong budget file to a conversation with Claude in Outlook. She wiped her chats in Settings and assumed that the file was now gone everywhere. A colleague asks whether that is really so.

It is not. She signs in to Claude for Outlook with a Claude account and connects directly to Anthropic. With that setup, the add-in sends her conversations to Anthropic, and they include the content that Claude reads from her mailbox and calendar along with any files she attaches. Clearing chat history removes only the copy in her browser. The messages and attached files that Anthropic keeps are not deleted by that action. Those follow Anthropic's retention for Claude for Outlook, which is deletion within 30 days of receipt or generation, apart from exceptions in the article "How long do you store my organization's data?"